The beta header `search-results-2025-06-09` had one job: enabling search result content blocks, the feature that gives retrieval-augmented generation (RAG) applications natural citations with proper source attribution. That job ended on August 8, 2025, when Anthropic took the feature out of beta on two platforms, the Claude API and Vertex AI. The announcement stated that the header was no longer required.